Archiving a workspace from a shell needs two variables: `WORKSPACE_ID` for the target workspace and `ANTHROPIC_API_KEY` for bearer authentication. With both set, this bodiless POST does the job:

```bash
curl https://api.anthropic.com/v1/organizations/workspaces/$WORKSPACE_ID/archive \
    -X POST \
    -H 'Content-Length: 0' \
    -H 'anthropic-version: 2026-10-21' \
    -H "Authorization: Bearer $ANTHROPIC_API_KEY"
```

The command declares an empty body with `Content-Length: 0` and passes version `2026-10-21`. What it invokes is the Claude API's beta Archive Workspace endpoint.